Starting in Claude Code plan mode means that work begins with a written plan, produced by Claude, which the engineer corrects before code is written. It replaces the traditional workflow, in which an engineer reads the design and starts coding. There, the details of how the change will be made, down to which files and which tests, remain in the engineer's head or at best in a ticket comment, where nobody else can review them.